A command-line tool checks app screenshots with Claude. It reads two kinds of local file: a screenshot in whatever folder the user runs it from, and a reference image shipped next to the script. The developer writes TypeScript with ES modules (ESM), where `__dirname` is undefined, and needs a way to locate both.

When reading local files to send to the Claude API from ESM TypeScript, the method depends on what the path is relative to. For the current working directory, a bare relative path is enough:

```typescript
fs.readFileSync("./sample.png");
```

For a file beside the script, the directory comes from `import.meta.url`:

```typescript
const here = path.dirname(fileURLToPath(import.meta.url));
```

`fileURLToPath` turns the module's URL into a file path, and `path.dirname` yields its folder. The tool loads the user's screenshot the first way and builds the reference image's path from `here`.